Constant context switching is the cost of having many coding agents running, and it can be "very mentally taxing at times," in the words of DoorDash co-founder and CTO Andy Fang. He was agreeing with an interviewer who found this way of working hard but also the most fun he had ever had coding, thanks to very fast prototyping and iteration. That interviewer was Boris Cherny, the creator of Claude Code, in the DoorDash installment of Anthropic's Office Hours series.